**"Correct any added host" step for MCP tunnels with your own certificate**

"Correct any added host" is the Docker Compose step in a domain or ID fix for a Claude Enterprise MCP tunnel that uses your own server certificate. It exists because an added host with a wrong value in `.env` still takes calls and fails them. Edit `.env` on every such host, and store a connect token there when the ID is new. Afterward, apply the change one host at a time, on each host whose `.env` or token changed.